Does the restriction need repeating each time someone adds Claude to another Slack channel? It doesn't, because the steps that limit Claude to approved channels are followed once. A channel that receives an invitation afterward takes its on-or-off state from the organization's default, and that default is now off. Claude remains off in the channel through this inheritance of the Claude Tag default. The procedure relies partly on the Claude Tag API, which is in beta and open to Claude Enterprise organizations only.